A readable label such as `prod-us-key` can be attached to an external key config when it is created through the Claude API. The label needs at least 1 character and allows at most 255, and a config created without one comes back with null in that field of the `ExternalKey` object. In `POST /v1/organizations/external_keys`, this optional parameter is called `display_name`.

```json
"display_name": "prod-us-key"
```